An IT operations assistant has grown to hundreds of custom tools, and its developer wrote a keyword filter to guess which ones to include with each request. He would like the platform to handle finding tools instead. His service calls Claude through the Converse API on Amazon Bedrock's `bedrock-runtime` endpoint.

Tool search, one of Claude's server-side tools, is the feature to use. It is generally available on all five platforms: the first-party Claude API, Claude Platform on AWS, Amazon Bedrock, Google Cloud Vertex AI and Microsoft Foundry.

His current integration is the obstacle. On `bedrock-runtime`, tool search works only through the InvokeModel API, and Converse does not support it. He can stay on Bedrock and on the same endpoint, but the calls that use tool search have to move from Converse to InvokeModel before the keyword filter can be retired.